# Decision guide: which Claude Agent SDK hook event reports what you want to observe?

Hooks in the Claude Agent SDK (Python and TypeScript) are callbacks tied to named agent events. For monitoring, the choice of event decides what you will see.

**"I want to know when delegated work is finished."** Choose `SubagentStop`. It is the event for monitoring subagents as they complete, and a callback on it can log a summary of each one.

**"I want a record of tools the agent used successfully."** Choose `PostToolUse`, which runs after a tool call succeeds and gives the callback the `tool_name`.

**"I want the agent's system notifications in Slack or another external service."** Choose `Notification`. It needs no matcher (the optional pattern that filters events), and its callback returns an empty object because it has no influence on agent behavior:

```python
options = ClaudeAgentOptions(
    hooks={
        "Notification": [HookMatcher(hooks=[notification_handler])],
    },
)
```

Here `notification_handler` stands for a callback you define.

**"Does `Notification` cover my particular case?"** That depends on the notification type.

- A user-prompt elicitation flow: yes, through `elicitation_complete` and `elicitation_response`.
- A mod calling `$.ui.notify`: yes, as `plugin_notification`.
- A permission request left waiting about six seconds on your `canUseTool` callback: yes, as `permission_prompt`, with TypeScript Agent SDK v0.3.233 or later, or Python Agent SDK v0.2.139 or later.
- `idle_prompt`, `auth_success` or `elicitation_dialog`: no. These originate in Claude Code's interactive UI, which is not running in an SDK session, so a monitoring design for an SDK app can't rely on them.